Before an online pottery store adds anything to Claude, its operations lead, Kenji, writes down which actions the addition offers. A colleague has proposed a plugin for texting order confirmations to buyers, and Kenji asks how many actions it brings and what they are called.

The plugin is Infobip Message, from the Claude Marketplace, and it provides two tools. A tool is an action that an AI agent can call. Their names are:

```
check_status
send
```

Kenji can set those names beside what the Infobip Message listing claims: an agent can send messages across SMS, RCS, MMS, and Viber through a single tool call, with the possibility of getting delivery reports back. His note records two tools, `check_status` and `send`.